**Q: Python worker, client ID plus secret, no user around. What does the auth setup for an MCP server look like?**

Use `ClientCredentialsOAuthProvider` from the MCP Python SDK (`pip install mcp`):

```python
from mcp.client.auth.extensions.client_credentials import (
    ClientCredentialsOAuthProvider,
)

provider = ClientCredentialsOAuthProvider(
    server_url="https://mcp.example.com/mcp",
    storage=InMemoryTokenStorage(),
    client_id="my-service",
    client_secret="s3cr3t",
    scope="read write",
    issuer="https://auth.example.com",
)
```

`InMemoryTokenStorage` is a class you write yourself, with async `get_tokens`, `set_tokens`, `get_client_info` and `set_client_info` methods. `issuer` pins the authorization server that provisioned the credentials, so the client won't send them to another one. Because the secret is long-lived, store the real value in a secrets manager instead of in code, and keep its permissions to the minimum required.